**Applying an Amazon Bedrock guardrail to gateway traffic**

Every request that the Claude apps gateway sends through its Bedrock upstreams can be put under an Amazon Bedrock guardrail, a capability added in Claude Code 2.1.281. The choice is all or nothing, so either each Bedrock upstream carries the setting or no Bedrock upstream does. The guardrail is specified by an `id` and a `version`, in the upstream setting written as `guardrail: {id, version}`.